**I thought one `cache_control` field at the top of the request was all caching needed these days. Same deal for Claude on Bedrock runtime?**

Not there. The top-level `cache_control` field turns on automatic prompt caching, and Amazon Bedrock's `bedrock-runtime` endpoint (the `InvokeModel` and `Converse` APIs) does not support automatic caching. Prompt caching itself is supported on this endpoint, but you have to use explicit cache breakpoints, which you place yourself instead of relying on the single top-level field. When you adapt a request for `bedrock-runtime`, remove the top-level `cache_control` field and set explicit breakpoints.